**Lab notebook: a first day of testing Linked billing**

These are an engineer's notes from trying Linked billing, the Claude Platform OAuth feature that bills a customer's Claude organization for the Claude usage in a product. The service is in beta, and its behavior can change.

**09:10.** Our OAuth app, the product's registration with Anthropic, is set up but not published. We picked a test customer and confirmed that its Claude organization pays Anthropic directly, which every Linked billing customer needs.

**09:40.** Dana volunteered to approve. She belongs to the test customer's organization but has neither the Admin role nor the Billing role there, so she can't. Marcus has Billing, so he takes over.

**10:05.** The right role isn't sufficient yet. An app that isn't live can be linked by its test users and nobody else. I added Marcus as a test user, a step that belongs ahead of any attempt to link.

**10:30.** Marcus approved the app, and his browser returned with a one-time code. A teammate asked whether we could bill the customer at this point. One step remains: Anthropic can bill the customer's organization for our back end's requests once the approval is given and our back end has exchanged the code.

**10:35.** Exchange done. We have a connection, the tie between the test customer's organization and our app.

**14:00.** Marcus asked when he would need to approve again. The approval happens once, and the connection holds until his organization ends it or we do.

**Next.** Finish linking and billing this customer, then test and publish the app.